**Products behind `attributed_list_price`.** This list-price value field of the Claude API's beta Get Skill Usage endpoint (`GET /v1/organizations/analytics/skills`; Claude Enterprise, `read:analytics` scope) comes from request-level attribution in Claude Code, Cowork and Office Agent. Chat usage in claude.ai carries no request-level attribution and contributes nothing. The field is consequently null on `chat` product rows. On ungrouped rows it covers only the Claude Code, Cowork and Office Agent share of the skill's usage, and it is null when no attributable usage exists.